A developer at a recipe-writing service adds a check for customers whom Anthropic has limited or banned. The responses contain nothing about it, and filtering the list for such customers returns a `400`. The HTTP client still uses headers copied from an older integration.

The `anthropic-beta` header is the place to look. On Claude Platform, user profiles (per-customer records with `uprof_` IDs) report restrictions and bans through `enforcement_status` and `enforcement_actions`. The `user-profiles-2026-09-04` beta, and any earlier user profiles beta, leaves both fields out of responses. The same betas cause the `enforcement_status[]` list filter to fail with a `400`, which explains both symptoms.

The repair is to take the user profiles beta out of the header. Any other betas listed there should stay, so the developer edits the header's value without dropping them.